# Design note: limiting what a Claude Tag custom connector can reach

A custom connector gives Claude Tag a credential for an HTTP API that has no entry in the **Add a connector** list. Its scope has two dimensions: the places (workspaces and channels) where it is on, and the requests its credential permits.

**Default reach.** When an admin adds the connector from the **Claude's connectors** tab, the result depends on the host. A host that is new to that tab becomes active in every workspace and channel on save. A host already under **Custom hosts** behaves the opposite way: its new credential is off everywhere until the admin chooses where it applies.

**Narrowing the places.** Three routes give a smaller reach:

1. Restrict the connector to some channels on its own page.
2. Create it from one workspace's or channel's page: click **Add** under **Claude's access**, select **Connector**, select **Custom connector** under **Connect new** on the **Connectors** tab, and click **Continue**.
3. Put it in a bundle, so that it applies in the places where the bundle applies: on the bundle's page, under **What's in it**, click **Add**, choose **Connector**, and select **Custom connector**.

**Narrowing the requests.** After saving, a credential that has an allow rule can be limited by HTTP method and path in the **Edit connection** dialog. Open it from **Edit** in the credential's row menu on the connector's page.

**Ordering.** Because that dialog comes after saving, a connector for a new host added from the tab is already on everywhere by then. To narrow the credential before any channel can use it, add the connector to a new bundle, select **Edit** from the menu on its row under **What's in it**, and add the bundle's places last.